JPMorganChase's Asset & Wealth Management business was, as of November 9, 2026, forming small, empowered teams. These teams placed the people with the deepest business insight and the boldest ideas alongside the firm's technology and product experts. According to Anthropic, the arrangement was helping them more easily build and deliver customized client investment solutions at scale.